**Q: Hi all! I enabled file checkpointing in my Claude Agent SDK app and the agent edits files fine, but `message.uuid` is always empty on user messages, so I have nothing to rewind to. I thought enabling checkpointing was enough. What did I miss?**

A: Enabling checkpointing tracks the file changes, but it doesn't deliver the IDs. You also need the `replay-user-messages` extra argument, which is required to receive user message UUIDs in the response stream. Each prompt that starts a turn is a checkpoint, and its user message's UUID is the restore point you pass to `rewind_files()` (Python) or `rewindFiles()` (TypeScript).

Python:

```python
options = ClaudeAgentOptions(
    enable_file_checkpointing=True,
    extra_args={"replay-user-messages": None},
)
```

TypeScript:

```typescript
const opts = {
  enableFileCheckpointing: true,
  extraArgs: { "replay-user-messages": null }
};
```

A user message that carries a tool result isn't a checkpoint, so don't rewind to its UUID.